**JuzPost - Social Media Scheduler: What the Plugin Is and What It Contains**

JuzPost - Social Media Scheduler is a plugin listed in the Claude marketplace on claude.com. Its purpose is to let a person schedule and publish social media posts from Claude. Eleven destinations are named in the listing: YouTube, Instagram, Facebook, TikTok, X, LinkedIn, Pinterest, Bluesky, Threads, Tumblr and WordPress. On cost, the listing calls JuzPost a "Free social media scheduler with low-cost paid plans," so by that description it is free and also offers paid plans.

A plugin of this kind bundles several parts under one name, and this one has five, of three types.

The first type is the connector, the part that links Claude to an outside service. The plugin has one, called Juzpost, and it connects to www.juzpost.com.

The second type is the skill, a named component that covers one area of work. Two skills come with the plugin. One is named setup and deals with the connection to JuzPost. The other is named social-media-scheduler and deals with the posts.

The third type is the command, whose name begins with a slash. The plugin's two commands are `/post`, which concerns a single new post, and `/queue`, which concerns posts already in JuzPost.

Counted together, the package holds one connector, two skills and two commands, and its listing page carries an "Add to Claude" link.